**Q: I'm new to this. If I run the Zoom plugin's bot workflow with a vague idea like "I want a meeting bot," what is Claude told to do first?**

Claude is told to pin down what the bot is for. Step one of the `/build-zoom-bot` workflow, a skill in the partner-built Zoom plugin in `anthropics/knowledge-work-plugins`, reads: "Clarify whether the bot needs to join, observe, transcribe, summarize, or act." Those five verbs are the options to sort through. Technology choices come afterward: the second step routes to Zoom's Meeting SDK and RTMS as the core implementation path. With a loose request like yours, the workflow has Claude settle which of those roles your bot needs before it moves to implementation.